A consultancy that works only with AWS tested its new help bot with "How do I host a Postgres database?" The bot, running Claude on Amazon Bedrock, gave a comprehensive answer covering multiple cloud providers and self-hosting options. The owner, Adaeze, wanted AWS answers only.

That broad answer is what comes back without a system prompt, the guidance that assigns Claude a role. Adding one in the Python `converse` call changes the result:

```python
system_prompt = """
You are an AWS cloud support specialist. Your job is to answer user queries related 
to cloud hosting services on AWS.
"""

response = client.converse(
    modelId=model_id,
    messages=messages,
    system=[{"text": system_prompt}]
)
```

With this role, the same Postgres question gets an answer focused exclusively on AWS solutions like RDS, Aurora and EC2-based deployments. It includes AWS-specific setup steps and mentions no competitors.